To authenticate, the poller in the self-hosted sandbox demos of anthropics/claude-quickstarts needs settings that agree with `claude-lock.json`, the file written by `ant apply`. Its environment key must belong to the environment that the lockfile names. Any `ANTHROPIC_BASE_URL` set in `.env` must also point at the same API host that `ant apply` talked to, which can be checked against the lockfile's `origin.base_url`. A mismatch on either point gives the poller a 401.